Asked for a full season preview, a cycling club's assistant looks up race results and then writes until it hits its length limit mid-paragraph. The developer expected an exception, saw none, and wonders whether something was swallowed.

Nothing was. In the TypeScript SDK's tool runner (`client.beta.messages.toolRunner`), a `stop_reason` of `max_tokens` on a plain text answer, one with no `tool_use` block, just ends the loop. The runner returns the truncated text as the final message. An app that wants to label the answer can read the stop reason itself:

```typescript
const message = await messageStream.finalMessage();
const hasToolUse = message.content.some((b) => b.type === "tool_use");
if (!hasToolUse && message.stop_reason === "max_tokens") {
  console.log("\n[Answer was cut short]");
}
```

Here `messageStream` is one iteration of a runner created with `stream: true`. The case differs when the turn carries a tool call: `max_tokens` then means a cut-off input, and the code must stop before the tool runs.